Effective tool use with the Claude API rests on six recommended practices:

1. Provide detailed descriptions, which Claude relies on heavily to understand when and how to use tools.
2. Use specific tool names, such as `get_current_weather` instead of `weather`.
3. Always validate tool inputs before execution.
4. Handle errors gracefully by returning informative messages so Claude can adapt.
5. Limit the tool count, since too many tools can confuse the model.
6. Test tool interactions to verify correct use in various scenarios.